**How a resumed session publishes on the right artifact version (TypeScript Agent SDK)**

A session that resumes and then publishes an artifact has to build on the correct version of it. Claude Code handles this by noting the artifact read in the `WebFetch` tool's result and consulting that note on resume. The note exists only for fetches of an artifact to which the session can publish, so other fetches lack it. Developers using the TypeScript Agent SDK can leave it alone. It appears on `WebFetchOutput` under the name `artifactRead`.